Liam manages an engineering program and wants Claude to reconstruct how a six-month migration went. He has dozens of files and can't decide which one to hand over first.

For research in Claude Cowork, a project tracker or kickoff doc works well as the starting resource. Claude pulls search terms from what it reads, so a document that names people, channels and files gives it more threads to follow across connected tools. Liam's tracker lists owners, Slack channels and linked documents, which makes it a good pick. With the tools he wants Claude to use already accessible, he tells it to work outward:

```
Follow each person across their channels, emails, and documents they reference. Check data against other sources.
```

Claude can continue that work for as many steps as the task needs.